Two engineers at a coworking-space chain generate a web page for each location with Claude Sonnet 5. Their system prompt already carries a two-sentence directive in `<frontend_aesthetics>` tags that bans overused fonts, purple gradients and predictable layouts. They were about to write a longer design guide from scratch.

A fuller treatment already exists: the frontend-design skill in the anthropics/claude-code GitHub repository, which covers avoiding generic AI design in more depth than the snippet does.

```text
https://github.com/anthropics/claude-code/blob/main/plugins/frontend-design/skills/frontend-design/SKILL.md
```

The short `<frontend_aesthetics>` directive remains useful on Claude Sonnet 5. It works well alongside the two reliable approaches to design variety, which are specifying a concrete alternative design and having the model propose options before it builds. The engineers can keep the snippet, add one of those approaches, and turn to the skill for more depth.